Two administrators at an engineering consultancy edit the same Claude setup for Slack within seconds of each other, and one finds his change replaced. Later his script tries to edit a different setup and is refused with a 400.

Both outcomes follow rules of the Claude Tag beta organization API. A Bundle is the set of grants and instructions attached to Slack channels or workspaces, and the rules cover three endpoints: Update Bundle, Update Bundle Plugins and Update Bundle Repositories.

```
POST /v1/organizations/claude_tag/bundles/{bundle_id}
POST /v1/organizations/claude_tag/bundles/{bundle_id}/plugins
POST /v1/organizations/claude_tag/bundles/{bundle_id}/repositories
```

On each of them the later of two updates wins, which is why his colleague's request took effect over his own. The 400 can have a separate cause: some Bundles are managed in claude.ai, and an update of such a Bundle through any of these three endpoints returns 400.